In auto mode on Claude Code v2.1.271 or later, most subagents have a dedicated tool for turning in their final report, with forks as an exception. The report is first reviewed by the classifier and then passed to the conversation that receives the subagent's result. Outside auto mode the tool is not provided. Its name is `SubagentHandback`.